**Decision guide: will an existing OpenAI test suite work against Claude?**

The Claude API's OpenAI SDK compatibility layer lets an official OpenAI SDK call Claude after a few changes: the base URL, the key, the model name and, for some keys, an `anthropic-workspace-id` header. Whether a suite gives useful results depends on which response fields its assertions read.

**Does the model choice limit access?** It does not. Every Claude model on the Claude API offers OpenAI SDK compatibility, provided through the Messages API.

**Do the tests inspect text or tool calls?** Those assertions have data to work with. `choices[].message.content`, `choices[].message.tool_calls` and `choices[].message.role` have full support, as do `choices[].finish_reason` and `choices[].index`.

**Do the tests score answers by log probabilities?** They need another method. The `logprobs` response field is always empty, and the request fields `logprobs` and `top_logprobs` are ignored.

**Are results grouped by `service_tier` or `system_fingerprint`?** Remove that grouping, because the layer leaves both fields empty in every response.

**Do any tests look at `choices[].message.refusal` or `choices[].message.audio`?** Neither is ever populated. A test that counts refusals from the `refusal` field would count none regardless of the reply, and a test that expects audio in the message has nothing to read.

**Is the goal a production system?** The layer is not considered a long-term or production-ready solution for most use cases. The native Claude API gives access to the full feature set, including PDF processing, citations, thinking and prompt caching.